**The `mcp-tunnel` chart address keeps an install on chart 2**

The chart address with `mcp-tunnel` is the one to use when a Claude Enterprise MCP tunnel install should remain on Helm chart 2 after setup reports `this release runs chart 2.x, and this is chart 3.x`. The address doesn't change with your install's name: it contains `mcp-tunnel` whatever the install is called. Also leave `tunnel.connectTokenSecret` out of your values.